**Q: We don't run Kubernetes. Does that rule out Claude Enterprise MCP tunnels, and what would we actually be deploying?**

Kubernetes isn't required. The tunnel stack, the containers that connect your private Model Context Protocol (MCP) servers to claude.ai, can run on Kubernetes with Helm or on a Linux host with Docker Compose. One deployment of the stack in a cluster or on a host is called an install.

A typical install has three parts:

- `tunnel-client`, the tunnel client, opens outbound connections to Anthropic.
- `mcp-proxy`, the proxy, matches each request's hostname to a route, which points to one MCP server.
- `setup`, the setup component, creates the proxy's server certificate and the certificate authority that signs it.

The containers come from Anthropic's published images.